# Two Ways to Handle Audio in Docker with the Zoom Video SDK for Linux

For Docker and headless environments, the PulseAudio setup guide in the Zoom plugin's video-sdk skill (`partner-built/zoom-plugin` in the anthropics/knowledge-work-plugins repository) describes two approaches and prefers the second.

## Approach A: virtual devices in PulseAudio

The first approach works at the system level. PulseAudio is installed, and the `pactl` command loads two modules: `module-null-sink` creates a device named `virtual_speaker`, and `module-null-source` creates one named `virtual_mic`. Two lines are then written to the Zoom configuration file, `~/.config/zoomus.conf`.

```bash
apt-get update && apt-get install -y pulseaudio

pactl load-module module-null-sink sink_name=virtual_speaker
pactl load-module module-null-source source_name=virtual_mic

mkdir -p ~/.config
echo "[General]" > ~/.config/zoomus.conf
echo "system.audio.type=default" >> ~/.config/zoomus.conf
```

## Approach B: virtual devices in the SDK

The second approach works in application code. The SDK's own virtual audio speaker and virtual mic are assigned on the session context in C++:

```cpp
session_context.virtualAudioSpeaker = new VirtualSpeaker();
session_context.virtualAudioMic = new VirtualMic();
```

## How they compare

| | Approach A | Approach B |
|---|---|---|
| Where the devices are made | PulseAudio, with `pactl load-module` | The SDK, on `session_context` |
| Written in | Shell commands | C++ |
| Names used | `virtual_speaker`, `virtual_mic` | `virtualAudioSpeaker`, `virtualAudioMic` |
| The guide's label | Docker/headless setup | "Better Approach" |

The preference for the SDK devices appears again in the guide's list of common issues. For the issue "No audio in Docker", the solution it gives is to use virtual audio devices in the SDK instead of system audio.